**Q: I added a second folder with `--add-dir`, and it has its own `CLAUDE.md`. Claude Code seems to ignore it. What am I missing?**

A: Most likely an environment variable. Claude Code 2.1.20, released on January 27, 2026, added support for loading `CLAUDE.md` files from additional directories specified with the `--add-dir` flag, but the flag alone was not enough. The feature required this variable to be set to `1`:

```bash
export CLAUDE_CODE_ADDITIONAL_DIRECTORIES_CLAUDE_MD=1
```

Set it, then start Claude Code with `--add-dir` pointing at your second folder. If the file still isn't loaded, run `claude --version` to confirm that you have 2.1.20 or later.